**Getting a newly enabled claude.ai plugin into an open terminal session**

You switch a plugin on at claude.ai while Claude Code is open in your terminal, and the plugin isn't there. The download waits for your next launch of Claude Code, and the same timing applies to removal when you switch a plugin off for your account. This follows from how terminal plugin sync works: on v2.1.273 or later it runs one time, in the background, at each start.